**Q: Why does the proposal review put the total at the very top? I'd have expected a summary of the job first.**

That placement is one of the rules in the output template for proposal-builder, a skill in Anthropic's Small Business plugin. The rule reads "Lead with the number," and the stated reason is that the price is what the owner opens the message to see.

Only a short heading with the customer and the job in four words sits above it. The total then appears in bold with one line on how it was priced. In the template's made-up example, that line is **USD 18,650**, followed by "Priced from your Fairmount job, adjusted for the extra unit and the lower-roof access." Comparable jobs, assumptions and risks all come afterward.